**Surely Claude pauses until the async check comes back?**

*I've always assumed an agent stops and waits for a tool result before moving on. So my payment step is naturally held behind the approval call, right?*

Not with async tools on Claude Platform. Claude keeps working while an async call runs, so it can call your payment tool before the approval has passed. The order of calls gives you no guarantee.

For risky steps such as a deploy, refund or payment, your application's code is the main safeguard. If the step needs an approval or a check first, enforce that requirement in your own code. Don't depend on how Claude reads a tool result to hold the step back, since text that merely looks like an approval can be mistaken for one.